**Q: I'm new to the anthropics/anthropic-sdk-python repo and found a file called REVIEW.md. What is it for, and can I just edit it if I want to add a review rule?**

REVIEW.md holds the code review instructions for the Anthropic SDK for Python. It lists the issues a reviewer should report as "Important", alongside functional bugs, and the issues a reviewer should not report.

You can edit only one part by hand. The generator writes the whole file except the part headed "This repository's own rules", which is where rules for reviewing the repository's hand-written code go. If your rule concerns hand-written code, add it under that heading. A change anywhere else in REVIEW.md belongs in the generator.